**No required inputs, three optional ones**

Listing External Storage with the Anthropic Terraform provider takes zero required arguments. Three optional settings adjust the request: one adds values to the `anthropic-beta` header (`betas`), one caps how many items are fetched (`max_items`), and one filters by user profile (`user_profile_ids`). These three make up the full set of inputs for the data source `anthropic_beta_external_storages`.

```hcl
data "anthropic_beta_external_storages" "example" {
  max_items        = 10
  user_profile_ids = ["uprof_..."]
}
```